**Matter Intake**

Matter Intake is an agent in the `litigation-legal` plugin of Anthropic's Claude for Legal repository. It provides uniform intake for a new matter. When it runs, it writes two files, matter.md and history.md, and it appends to the log. The agent is started with a single command:

```
/litigation-legal:matter-intake
```